**OpenShell policy proposals: where does the agent send one, and how does it wait for the decision?**

The openshell-policy-advisor skill, from NVIDIA OpenShell's policy advisor guide and shipped in anthropics/claude-quickstarts, names one address for submitting and one path for waiting:

```
http://policy.local/v1/proposals
/v1/proposals/{chunk_id}/wait?timeout=300
```

The agent submits to the first, and the skill asks for "the narrowest proposal". It then waits on the second, where `{chunk_id}` is a placeholder in the path and the `timeout` parameter is set to 300. These steps belong to the process that follows a `policy_denied` failure when the user's task still needs the request, and they come after reading `/etc/openshell/skills/policy_advisor.md` and inspecting the current policy.